`ce-project-tags-2026-10-09` is the value of the `anthropic-beta` header that every call to Get Project Tags must carry. Get Project Tags is the Claude Admin API endpoint for retrieving a project's tags, in beta for eligible Claude Enterprise organizations. The SDKs and the `ant` CLI add the header on their own, while a hand-written HTTP request has to set it explicitly.

```
anthropic-beta: ce-project-tags-2026-10-09
```